Amara's inventory agent produces one giant stock export and dozens of tiny lookups. She wants the export reduced to a line such as "stock export reviewed; listing dropped", the tiny lookups left alone, and the trimming done at moments she picks.

A client-side rolling buffer fits: her own code rewrites the messages array before sending it to the Claude API and decides what survives and when. It gives finer control than server-side context editing or compaction. Context editing swaps a whole tool result for a generic placeholder, whereas client-side code can collapse a bulky result to a one-line extract, leave small results untouched, and time the prune to protect a prompt cache prefix.

One risk applies. On models that run a preserved thinking check, such edits invalidate the later thinking blocks and the next request can be rejected. There, Amara uses the server-side edits or drops the affected thinking blocks.